At a design agency, an IT administrator found that some staff had plugins attached to their claude.ai accounts, and she did not want those plugins showing up when the same people opened Claude Code in a terminal to work on client codebases. Asking each person to tidy their own account was slow and unreliable.

Claude Code has a managed setting for this case: `syncClaudeAiPlugins`. With it, an administrator can stop plugins from members' claude.ai accounts from loading in terminal sessions. It belongs to the set of plugin controls an organization enforces through managed settings, alongside allowlisting or blocklisting marketplace sources, force-enabling plugins and limiting hooks. The reason to care is that a Claude Code plugin can execute arbitrary code on the machine with the user's privileges, so the administrator may want to decide centrally which plugins reach the terminal.